# Incident review: a Claude Tag thread that stayed blocked after a restart

**Context.** The organization is on Claude Enterprise and uses Inference hooks, so each governed request goes to its AI security server for an allow or deny verdict before inference. This server evaluates the whole transcript. Claude Tag is the Claude product the team uses in Slack.

**Sequence of events**

1. A user posted a reply in a Slack thread, and the server denied it.
2. The user posted a reworded reply below it, which was denied as well.
3. The user sent `@Claude !restart`, asked again and was denied a third time.

**Cause.** Every request includes the full conversation, so the first denied reply travelled with the reworded one, and a server that judges the whole transcript denied it again. The restart failed for a related reason: a new Claude Tag session rereads the messages still in Slack, and the original reply was still there.

**Could the server have removed the text?** No. Inference hooks verdicts are allow or deny, with no support for rewriting or redacting a prompt. The user has to take the denied content out of what the app sends next, along with any file Claude would read again.

**Resolution, in this order**

1. Edit the denied message. When it is a reply, as here, deleting it also works.
2. Send the command on its own, where Claude was answering. That is either the same thread or the channel's top level.

```
@Claude !restart
```

The user deleted the original reply, restarted in the thread, and the new session no longer contained the denied text.